**A plugin component missing with no error on older versions**

On a Claude Code release older than v2.1.265, a plugin could load without one of its components and give no error about it. This happened when Claude Code couldn't check a default component folder, which it then regarded as simply not there. Current behavior names the path and the operating system's code instead, in a message like `skills path couldn't be checked: /home/user/my-plugin/skills (ELOOP)`.